`max_tokens` can affect prompt caching costs when Resumable Messages (beta) runs on Claude Models on Google Cloud (Google managed). On that platform, changing the value can cause another cache write, and so can the order of the JSON fields in a request. Some SDKs spell the parameter differently:

- PHP: `maxTokens`
- Java: `.maxTokens()`
- C#: `MaxTokens`
- Go: `MaxTokens`